**Q: As far as I know, Claude can't see anything after its training cutoff unless I build my own search pipeline and paste results in. Still true?**

You don't need to build that pipeline, because the Claude API offers web search and web fetch as Anthropic-provided tools. They cover two needs: information past Claude's training cutoff, such as news, current events or recent docs, and the content of a specific URL.

Both are server-side tools, which run entirely on Anthropic infrastructure after you declare them in `tools`. Claude issues a search query or a URL, Anthropic executes the request, and the results come back with citations. Your application doesn't perform the search or download the page.